Agents that work productively alongside a person for hours or days are the trend that most excites one AI coding company, which is also excited about firms beginning to run internal "software factories" that keep improving their software on autopilot. Its co-founder, Michael Truell, told Anthropic that coding has been a bellwether for other fields, where the shift from answering questions to taking action offers founders fertile ground. The company is Cursor.